**Porting threaded Claude code between SDK languages**

Moving a conversation that uses message threads (beta, Claude Messages API) from Python or TypeScript to C#, Go, Java, PHP or Ruby changes some method names but not the behavior. A developer who needs to stream a turn, get structured output or run a tool runner on the thread can use the SDK's message thread helper, which also provides `append`, `update`, `fork` and `params`. Its first releases are Python 2.2.0, TypeScript 1.2.0, Go v2.2.0, Java 3.2.0, C# 13.2.0, PHP 1.2.0 and Ruby 2.2.0. The Rust SDK accepts the `thread` parameter but lacks this helper.